An oncology fellow is starting a small study and has hundreds of free-text clinic notes. He wonders whether there is a tool he can simply ask in plain words, or whether he must learn a special command first.

In Anthropic's anthropics/healthcare repository, the healthcare plugin's clinical-note-extract skill lists the everyday phrasings it is meant for: "extract [variables] from this note", "abstract this chart", "pull structured data from these notes" and "what does this note say about [field]". The bracketed parts stand for whatever the user wants, so the fellow could write "what does this note say about tumor stage". The skill is also intended for building a chart-abstraction, registry or cohort dataset from unstructured clinical text, which matches his goal of turning narrative notes into a study cohort.